The recording bot, a production architecture in the Zoom plugin's `meeting-sdk/linux` skill, captures a meeting's media with the Zoom Meeting SDK for Linux. After joining, it calls `StartRawRecording` and subscribes to both audio and video. It writes the raw data as YUV video and PCM audio, merges the two with FFmpeg, and uploads the result to storage.

```
Join Meeting → StartRawRecording → Subscribe Audio+Video → 
Write YUV+PCM → FFmpeg Merge → Upload to Storage
```